# Troubleshooting: finding a Claude for Life Sciences integration and understanding its reach

Claude for Life Sciences connects Claude to platforms and databases in two ways: Model Context Protocol (MCP) connectors and desktop extensions. Either kind lets a user query data in natural language and receive answers with source citations. Knowing which kind an integration is resolves the first two problems below.

**Problem: a core lab wants to batch process sequencing data with 10x Genomics but does not know where the integration runs.**
The 10x Genomics integration is offered as a Desktop Extension, accessed in the Claude Desktop App. Download that app and use the integration there. It handles single cell and spatial analysis as a conversation, both for core labs doing batch processing and for biologists analyzing their own sequencing data.

**Problem: a researcher cannot locate ToolUniverse.**
ToolUniverse is also a Desktop Extension for the Claude Desktop App. In that app it gives Claude a library of 600+ vetted scientific tools. Claude can use them to explore large hypothesis spaces, compare competing hypotheses, and iterate through fast-to-slow cycles of analysis.

**Problem: a scientist expects the Benchling connector to open records that her Benchling permissions do not cover.**
The Benchling connector maintains existing access permissions, so the permissions already in place continue to apply. Within them, she can ask questions about Benchling R&D platform data and get clear summaries.

**Problem: a colleague wants to check where a Benchling summary came from.**
Follow the links in the summary. They lead back to the source experiments, notebooks and structured records.